After every magnified view, a watch repair shop's agent clicks the wrong part number. The developer had added a step that remembers the last enlarged area and treats the next click from Claude (`claude-opus-5-6`) as a position inside it.

That step should go. In the computer toolset (`BetaAbstractComputerToolset20260801`, in beta in the Python and TypeScript SDKs), there is one coordinate system: the full screenshot that the driver returns. Each `coordinate`, each `start_coordinate`, and both corners of a `zoom` `region` are pixel positions in that screenshot, and the SDK passes them to the driver's methods unchanged.

A `zoom` image doesn't shift the system. The points that follow it are still positions in the full screenshot, so the driver needs no memory of the zoomed area. The one conversion left is for size: when screenshots differ in size from the display, the driver scales between screenshot pixels and display pixels.